**Totally lost mid-drill in cold-call-prep. Then what?**

You are sent back to the reading. The `cold-call-prep` skill, from the Law Student plugin in Anthropic's claude-for-legal repository, drills a student on likely in-class questions about an assigned case. For a student who is genuinely lost, it instructs Claude to tell them to re-read the case, with this wording: "This is a re-read, not a guess-your-way-through. Come back when you've read it again." That is the last branch in the drill's list of responses. The earlier branches cover a student who is wrong or stuck, and in those situations Claude is told to ask narrowing questions instead.